**Can I change the bucket name or region with Update External Storage, or just the label? And how long can the label be?**

Just the label. The Claude API's beta Update External Storage endpoint, `POST /v1/organizations/external_storage/{external_storage_id}`, has a single body parameter, `display_name`, which is the human-friendly name of the storage. It takes either a string or null. A string must be at least 1 character and at most 255 characters long, and null clears the name.

```json
{
  "display_name": "x"
}
```

The bucket name and region appear in the returned `provider_config`, but the endpoint has no body parameter for them.